Has your self-hosted Claude Managed Agents environment on Kubernetes run any sessions? If not, enabling the egress gateway needs no cleanup. If so, save the `/workspace` files you want first, because the cleanup erases them for good across all sessions, even completed ones. It's required because sandboxes created before the switch can't start their workers afterward. In the `cma` namespace, scale the `cma-dispatcher` deployment to 0 replicas, then delete with `--all` the `sandboxwarmpools` and `sandboxclaims`, plus the `sandboxes` on Google Kubernetes Engine. You're finished when `kubectl -n cma get sandboxes,pods,pvc` comes back empty.